Cache pre-warming on the Claude API, done with a `max_tokens: 0` request, spends a cache-write charge now to lower time to first token (TTFT) on the next real request. Three conditions must all hold for it to pay off. People have to notice first-request latency, as in chat, voice and other interactive apps and unlike background jobs. The shared prefix has to be large enough that a cold write is noticeably slow. And a moment before traffic must exist for sending it: app startup, worker boot, post-deploy, or the start of a scheduled window.